**Q: We generate managed settings with a `policyHelper`. Can I add `parentSettingsBehavior: "merge"` so Claude Desktop passes our Claude apps gateway policy through?**

No. On fleets where `policyHelper` supplies Claude Code's managed settings, Claude Code doesn't merge parent settings, so the opt-in isn't usable there. Parent settings are what an app such as Claude Desktop passes when it starts Claude Code, and they are how Desktop delivers Claude apps gateway policy, such as the egress allowlist, to its embedded sessions. On other fleets, `parentSettingsBehavior: "merge"` keeps Claude Code from ignoring those settings when an admin source supplies the machine's managed settings.